**Q: Before I wire schema retrieval into my Claude prompt, I'd love to sanity-check it. What does a search return in the Cookbook's text-to-SQL example, and did it find sensible columns?**

Each result holds a `similarity` score and the column's `metadata` (table, column and type). In the Claude Cookbook's Text to SQL guide (Python, September 23, 2024), `vectordb` is the guide's `VectorDB` store of column descriptions embedded with VoyageAI `voyage-2`, and it is tested like this:

```python
test_query = "What is the average salary of employees in each department?"
results = vectordb.search(test_query)
for result in results:
    print(f"Similarity: {result['similarity']}, Metadata: {result['metadata']}")
```

The top matches were `employees.salary` (about 0.73), `employees.department_id` (about 0.73) and `departments.name` (about 0.68). All three columns appeared in the SQL later generated for that question.